The model list for refusals and fallback pricing on Claude Platform, the rules on which declined requests are billed and what a retry adds, covers these IDs:

- Haiku: `claude-haiku-5-5`
- Sonnet: `claude-sonnet-5-5`, `claude-sonnet-5-6`
- Opus: `claude-opus-5`, `claude-opus-5-5`, `claude-opus-5-6`
- Fable: `claude-fable-5`, `claude-fable-5-1`, `claude-fable-5-2`
- Mythos: `claude-mythos-5`, `claude-mythos-5-1`, `claude-mythos-5-2`

A billed refusal is charged at the prices of whichever model ran the request.